`output_config.format` replaced `output_format` on January 29, 2026, the day structured outputs (guaranteed schema conformance for Claude's responses) came out of beta on the Claude API for Claude Sonnet 4.5, Claude Opus 4.5, and Claude Haiku 4.5.

```text
During the beta:          output_format
From January 29, 2026:    output_config.format
```

The same release removed the need for a beta header on the Claude API. Existing beta users could continue sending the header during a transition period.